Comparative latency ranks Claude models against the rest of the current lineup instead of giving a time measurement. Claude Haiku 5.5 is rated Fastest and Claude Sonnet 5.6 is rated Fast. Claude Opus 5.6 and Claude Fable 5.2 share the Moderate rating. The delay that a particular request sees depends on three further things: prompt length, output length, and thinking effort.